**A nightly job whose approved call is denied anyway**

Dana, a DevOps engineer, runs Claude Code unattended every night. In non-interactive mode she uses `--permission-prompt-tool`, so a tool of hers answers permission prompts, and it returns `allow`. One call still fails with this message:

```
MCP tool requires user interaction; not supported via --permission-prompt-tool
```

The denied tool comes from a Model Context Protocol (MCP) server whose author set `_meta["anthropic/requiresUserInteraction"]` to `true` in the tool's `tools/list` entry. That flag means the permission prompt has to reach a person. When the prompt tool returns `allow` for a flagged tool, Claude Code converts the result to a deny with the message above.

Changing her prompt tool's logic won't help Dana. The step that calls the flagged tool needs a person to answer its prompt, for example in an interactive Claude Code session. The server's unflagged tools keep their normal permission behavior.